Importer, distributor and authorized representative are three EU AI Act roles described in the ai-governance-legal plugin's cold-start-interview skill. As the skill puts them, an importer brings an AI system into the EU from a provider that is established outside the EU. A distributor makes an AI system available on the EU market while being neither its provider nor its importer. An authorized representative is itself established in the EU and acts on behalf of a non-EU provider.